`--plugin-dir`, `--plugin-url`, and `claude plugin init` each let you run a Claude Code plugin you're writing without a marketplace:

* `--plugin-dir` loads a directory or a `.zip` archive for one session.
* `--plugin-url` fetches a `.zip` archive from a URL for one session.
* `claude plugin init` scaffolds a plugin under `~/.claude/skills/` that loads across sessions.

The two flags are passed when you start `claude` from your shell, for example `claude --plugin-dir ./my-first-plugin`.